**Q: At my company people say "user" and mean two different things depending on the team, and it causes endless confusion in reports. Does a skill built with Anthropic's data-context-extractor deal with that at all?**

It does, under a heading called Entity Disambiguation. The template of the data-context-extractor skill, in the data plugin of the anthropics/knowledge-work-plugins repository, tells the generated skill to clarify which entity users mean when they mention an ambiguous term. Its example happens to be "User," which can mean an Account (an individual login or profile) or an Organization (a billing entity that can have multiple accounts). Each meaning is tied to a table and an ID field:

```markdown
- **Account**: An individual login/profile ([PRIMARY_TABLE]: [ID_FIELD])
- **Organization**: A billing entity that can have multiple accounts ([ORG_TABLE]: [ORG_ID])
```

This is an example format, to be customized based on discovery.